Where do the replacement values come from when a Claude Enterprise MCP tunnel install holds the wrong domain or ID? They're shown on the page of the tunnel the install should be using. An engineer making the fix asks an Owner or Primary Owner to read them. That person goes to https://claude.ai/admin-settings/tunnels, which is **Organization settings > Tunnels** in claude.ai, and opens the tunnel from there.